**Some `filename` values in my Compliance API attachment listing look like paths instead of plain names like `document.pdf`. Is something wrong with my parsing?**

Your parsing is probably fine. In the Claude Compliance API, `GET /v1/compliance/apps/projects/{project_id}/attachments` describes each binary file with a `ProjectFile` object, and its `filename` is ordinarily the file's display name, such as `document.pdf`. The meaning changes in a project whose `is_coordinated` is true: there, `filename` holds the file's path from the project's root.

File IDs in such a project start with `claude_proj_file_`, which is one way to recognize the case. Code that handles these projects should treat `filename` as a root-relative path.